Sometimes the attempt to reuse a customer's existing workspace for Enterprise Frontier Safeguards (EFS) ends at the bucket step, and the platform has to switch from the Admin API to the Claude Console. There it creates a new linked workspace, meaning one tied to that customer's user profile. The signal for this switch is an Admin API bucket-attach request that comes back with `baa_confirmation_required`.